`ANTHROPIC_API_KEY` and `ANTHROPIC_AUTH_TOKEN` each take priority over a terminal login when the Anthropic Terraform provider (beta) looks for credentials. The login itself comes from `ant auth login`, which stores it in a profile, a named configuration file that the provider uses. If your shell exports either variable, remove it with `unset` so that the login takes effect:

```bash
unset ANTHROPIC_API_KEY
unset ANTHROPIC_AUTH_TOKEN
ant auth login
```